**Q: How do I get Code Review costs into a spreadsheet, broken down by repo?**

Use the Download CSV button in Code Review admin settings, announced in the Claude Code 2.1.323 changelog. It exports review costs per repository, and you have two choices to make. The first is the time breakdown: by month, week or day. The second is the coverage: one repository, one GitHub organization, or all. For example, you could export weekly costs per repository for a single GitHub organization, or daily costs for just one repository.